A sports-statistics chatbot team is putting together training material for new reviewers and plans to link to flagged conversations from this spring's investigations. The links point straight into the Amazon S3 bucket where Anthropic wrote them.

Those links will go dead. In the Case bucket used by Enterprise Frontier Safeguards (beta), Transcripts, the readable message copies under `transcripts/flagged/`, expire after up to 30 days. Safety Cases, Safety Notices and response files last far longer, 2,555 days (about 7 years) by default, so an old case file can name a Transcript that is already gone.

The team should copy any Transcript it needs for longer to other storage before it expires and link there. Editing the bucket's lifecycle rules directly is the wrong remedy: a bucket that lacks a required rule, or that adds an expiry rule, fails **Test setup** or a later check.